**How to set up a deal in the deal-tracker skill**

Deal Setup is the first step of deal-tracker, a skill in the investment-banking plugin of Anthropic's anthropics/financial-services repository. It tells Claude to capture eight things for each deal, and a banker adding a deal can gather them in the same order.

1. **Name the deal.** Give the deal name or code name in the form "Project [Name]".
2. **Identify the client.** This is the name of the seller or the buyer.
3. **Choose the deal type.** The four options are sell-side, buy-side, financing and restructuring.
4. **State the role.** The bank acts as lead advisor or co-advisor, or it provides a fairness opinion.
5. **Give the size.** The skill measures deal size as expected enterprise value.
6. **Place the deal at a stage.** There are eight, in this order: Pre-mandate → Engaged → Marketing → IOI → Diligence → Final bids → Signing → Close. IOI stands for indication of interest.
7. **List the team.** Record the MD (managing director), VP (vice president), Associate and Analyst assigned.
8. **Enter the key dates.** Six are recorded: the engagement date, CIM distribution, the IOI deadline, management meetings, the final bid deadline and the target close. A CIM is a Confidential Information Memorandum.

Deal type and role are separate fields, so a single entry carries both, for example a financing on which the bank is co-advisor.